**Q: Can I script telemetry destinations and workspace rate limits through the Admin API in C#? And is there a way to test a destination?**

All three are supported in the Anthropic C# SDK. Version 12.56.0 (2026-10-14) added telemetry destinations to the Admin API, and the same release added a telemetry destination test endpoint. Updating workspace rate limits came a little later: version 12.59.0 (2026-10-20) added workspace rate-limit updates to the Admin API. A script that does everything needs 12.59.0 or later.

Telemetry destinations changed again in version 13.22.0 (2026-12-16). That release added support for them outside beta and removed deprecated fields from the beta resource. After it, `last_error`, `last_error_at` and `last_success_at` are read under `delivery_health.traces` instead of directly under `delivery_health`.